**Q: For an always-on agent, can't each webhook and scheduled job just call the agent directly? Seems simplest.**

It is tempting, but Anthropic's guide "Building always-on agents" points to failure modes in that design. Two events arriving at the same time can start competing runs, and a crash can lose an event entirely. The guide's alternative is an event inbox: a durable list that every event source writes to, including webhooks, scheduled tasks and background jobs. Sources send their events to the inbox instead of calling the agent, and a single worker picks them up. That arrangement lets the worker start runs without losing or duplicating events.